**Which HTTP layer does the Claude SDK for PHP actually send requests through, and do I have to register it somewhere?**

There is nothing to register. The Anthropic PHP SDK relies on PSR-18, the PHP standard interface for HTTP clients, and it automatically discovers any PSR-18 client that is installed in your project.

You get to pick the client, but Guzzle is the recommended choice. When Guzzle is the client that the SDK discovers, the SDK configures it for streaming with no additional setup. That matters because streaming needs a client that hands over the response body incrementally. To install the SDK together with Guzzle, run:

```bash
composer require "anthropic-ai/sdk" "guzzlehttp/guzzle:^7"
```